**Credentials for workspaces, members, external keys and telemetry destinations**

`anthropic_workspace`, `anthropic_workspace_member`, `anthropic_external_key`, `anthropic_telemetry_destination` (an OpenTelemetry destination) and the organization user data sources form one credential group in the Anthropic Terraform provider. On the Claude API, they accept a federation profile whose rule has `org:admin`, a login with `--scope org:admin`, or an Admin API key. A workspace-scoped Developer API key isn't accepted. The Admin API key comes with a caveat: use an `org:admin` token instead to change workspace members, external keys or OpenTelemetry destinations.